**When should an MCP client stop advertising an extension that was promoted to Core?**

The moment comes when the peer drops support for every protocol revision older than the one that made the feature core, and no additional sunset period applies. Until then a client SHOULD go on advertising the identifier, which lets servers that have not yet adopted the newer revision fall back to the extension. Requests under older revisions follow the extension's final revision. SEP-3392, the Model Context Protocol Extension Lifecycle process created 2026-09-25, names the released core revision R and sets these rules for anything earlier than R.